Picking the right MCP server behind a tunnel comes down to matching a name in two places. With MCP tunnels on Claude Platform (research preview), the quickstart's sample server answers Claude at `https://echo.<your-tunnel-domain>/mcp`. The `echo` part is the key of the route `echo: http://hello-mcp:9000` in `config/mcp-proxy.yaml`, not the container name `hello-mcp`. When adding the tunnel to an agent in the Claude Console, type `mcp` into **Path** and that route key, `echo`, into **Subdomain**.